**Three credential features that sound alike on Claude Platform**

Within one week of May 2026, Claude Platform gained three features that all concern authentication. Each one applies to a different connection.

**A workload calling the Claude API.** Workload Identity Federation launched on May 4, 2026, as an alternative to long-lived static API keys. The workload presents a short-lived OIDC token issued by the team's own identity provider. Named providers included AWS IAM, Google Cloud, GitHub Actions, Kubernetes, Microsoft Entra ID, Okta, and SPIFFE, among others. Issuers and federation rules are configured in the Claude Console, after which the SDK performs token exchange and refresh automatically.

**Credentials held in a Claude Managed Agents vault.** Claude Managed Agents is the managed agent harness that launched in beta on April 8, 2026. On May 6, 2026, its vault credentials of type `mcp_oauth` gained support for background refresh. That day also brought webhooks, whose event types included vault lifecycle events alongside session lifecycle events. New filtering and sorting options arrived too: sessions could be filtered by status, and events by type or by creation time.

**Access to Claude through AWS.** Claude Platform on AWS launched on May 11, 2026, with IAM authentication and AWS billing, running the Claude API on Anthropic-managed infrastructure. It is a separate offering from Claude in Amazon Bedrock, which had opened to all Bedrock customers on April 16, 2026, through the Messages API endpoint `/anthropic/v1/messages`.

AWS IAM appears twice here. In Workload Identity Federation, it is one possible identity provider among several. In Claude Platform on AWS, IAM is the authentication method of the offering itself. A Kubernetes service that wants to stop storing an API key belongs to the first case, and refreshing an agent's `mcp_oauth` credential belongs to the second.